**`stop_details.type` and `session.error` with Managed Agents async tools**

`stop_details.type` equals `refusal` on an idle event that reports a refusal in Claude Managed Agents. With async tools, check it on every idle, `requires_action` ones included, and read `session.error` events too. In Python:

```python
if event.type == "session.error":
    print(f"Session error: {event.error.message}")
elif event.type == "session.status_idle":
    if event.stop_details:
        print(f"Stopped early: {event.stop_details.type}")
```

A refusal or error can stop the agent while its scripts stay open, and a `user.interrupt` ends them. Refusals are reported only on an idle, which might never arrive, so a quiet `running` session can need a `user.message` or `user.interrupt`.